# Code review: a greeting script using the Anthropic SDK for Python

A developer submitted this script, which should greet `claude-opus-5-6` through the Claude API and show the answer.

```python
import os
from anthropic import Anthropic

client = Anthropic(
    api_key=os.environ.get("ANTHROPIC_API_KEY"),
)

message = client.messages.create(
    max_tokens=1024,
    messages=[{"content": "Hello, Claude"}],
    model="claude-opus-5-6",
)
```

**Client construction: correct, but longer than needed.** Importing `Anthropic` from `anthropic` and calling the class is the right way to get a client. The `api_key` line repeats what the client does anyway, because `ANTHROPIC_API_KEY` is where it looks for its key by default. Dropping the argument also makes `import os` unnecessary. Keeping the explicit form is acceptable too.

**Message shape: change requested.** The `messages` argument is a list of dictionaries, and each dictionary carries a `role` key and a `content` key. The submitted entry has only `content`. It should read `{"role": "user", "content": "Hello, Claude"}`.

**Request arguments: correct.** The call to `client.messages.create()` supplies `max_tokens`, `messages` and `model`.

**Output: change requested.** The script stores the result and never displays it. Claude's reply is available as `message.content`.

The revised version:

```python
from anthropic import Anthropic

client = Anthropic()

message = client.messages.create(
    max_tokens=1024,
    messages=[{"role": "user", "content": "Hello, Claude"}],
    model="claude-opus-5-6",
)
print(message.content)
```

Since the key is no longer named in the code, `ANTHROPIC_API_KEY` has to be set in the environment where the script runs.